`openTelemetry` has two positions in the Anthropic TypeScript SDK, and its contents depend on the position. In the `new Anthropic({...})` constructor it configures OpenTelemetry for the client: it is either an object with `tracerProvider` and `traces`, or the value `false`. In the request options of one call, passed as the second argument, it holds per-call settings such as `conversationId`.

```typescript
// Client level; provider is an OpenTelemetry TracerProvider.
const client = new Anthropic({
  openTelemetry: { tracerProvider: provider, traces: { contentMode: "content" } },
});

// Call level.
await client.messages.create(
  { model: "claude-opus-5-6", max_tokens: 1024, messages: [{ role: "user", content: "Hello, Claude" }] },
  { openTelemetry: { conversationId: "conv_42" } },
);
```